# What publication in the Claude directory means

Developers submit two kinds of things to the Claude directory through the developer portal at claude.ai/directory/manage: plugin bundles and MCP connectors. The portal shows one status for each submission, and the status **Published** means the listing is live. An **Approved** submission has passed but is not live yet, and a plugin can be installed only once it reaches **Published**.

## One directory, several surfaces

A published listing goes into a single directory. claude.ai, the Claude desktop app, the Claude mobile apps, and Cowork all share it, and this holds for plugin bundles and MCP connectors alike.

A shared directory does not make a plugin behave identically everywhere. A plugin is made of components, and which of those components load depends on the surface, meaning the app or product in which the person is using Claude. Appearing in the directory and loading in full are separate questions, so a plugin author should check component support for each surface before describing what the plugin does there.

## Labels on connector listings

Connector listings can carry one of two labels, **Community** or **Verified**, and each means something different to the people installing the connector. A newly published MCP connector is listed as **Community** by default. This follows from the review path: Anthropic scans every connector submission automatically and, by default, approves it as a Community connector, after which someone who can edit the listing selects **Publish**.

The **Verified** label has no application. A developer with a published connector cannot apply to have it made Verified, so a launch plan should assume the Community label.